**Trace: one `navigate` call through a TypeScript browser toolset**

Suppose `claude-opus-5-6`, using the browser use tool through the TypeScript SDK's beta browser toolset, asks to open `www.iana.org`. `MyBrowser` is your subclass of `BetaAbstractBrowserToolset20260801`, built as `new MyBrowser(backend, { urlPolicy })`, where `backend` wraps your browser automation library.

1. **The call starts.** `client.beta.messages.toolRunner` was given `tools: [browser]`, `stream: true`, and `runToolsEagerly: true`, so the call can begin before the response ends.

2. **The URL policy runs.** It is a function that throws to refuse and returns nothing to permit.

```typescript
const ALLOWED_HOSTS = ["example.com", "iana.org"];
const SCHEME_PREFIX = /^[a-z][a-z0-9+.-]*:/i;

function isAllowed(url: string): boolean {
  if (url.toLowerCase() === "about:blank") {
    return true;
  }
  const withScheme = SCHEME_PREFIX.test(url) ? url : `https://${url}`;
  const parsed = URL.parse(withScheme.replaceAll("\\", "/"));
  const host = parsed?.hostname ?? "";
  const listed = ALLOWED_HOSTS.some((name) => host === name || host.endsWith(`.${name}`));
  return (parsed?.protocol === "http:" || parsed?.protocol === "https:") && listed;
}

function urlPolicy(ctx: BetaURLContext, url: string): void {
  if (!isAllowed(url)) {
    throw new ToolError(`blocked: ${url} is not on an allowed host`);
  }
}
```

The check adds `https://`, turns backslashes into slashes as a browser would, and finds a subdomain of `iana.org`, so the URL passes. An unparseable URL would fail. This check is an example, not a production policy.

3. **`navigate` runs.** `input.url` is still `www.iana.org`, exactly as Claude wrote it, so the backend must add `https://` the same way. The value could also be `"back"`, `"forward"`, or `"reload"`. The member passes `input.tab_id` along and returns `{ url, status, title }`.

4. **The run finishes.** A `for await (const stream of runner)` loop reads each `await stream.finalMessage()`, and a `finally` block calls `await browser.close()`.

The policy checks `navigate` URLs. A clicked link or a redirect can still take the browser to loopback, link-local, or private addresses.